A computational biologist is assembling a dataset by hand from a count matrix and two tables, and she wants to know the minimum it must contain for scvi-tools. The data preparation reference in Anthropic's Bio-Research plugin lists three required parts of the AnnData object. The first is raw integer counts, held in `adata.X` or in `adata.layers["counts"]`, and sparse format is OK. The second is `adata.obs`, a DataFrame of cell metadata. The third is `adata.var`, a DataFrame of gene metadata. The counts must be raw because scvi-tools needs integer counts and not normalized data. She can test the matrix and preserve the counts before any normalization:

```python
print(f"X contains integers: {np.allclose(adata.X.data, adata.X.data.astype(int))}")
adata.layers["counts"] = adata.X.copy()
```

In this code, `np` is numpy.